A language-school chain applies to Anthropic from its HR-software vendor's link, and the developer prepares notes about that one tool only. The chain also runs Claude in other clouds and offers students a conversation-practice app.

The application, for zero data retention or Enterprise Frontier Safeguards (EFS, in beta), asks about that other use too. From cloud admins, the developer collects the IDs of the company's other Claude organizations, AWS accounts, Google Cloud projects and Azure subscriptions that use Claude. Google Cloud projects are given by project number.

From the product team, he needs three things: whether people outside the company use a product that it built on Claude, whether those people can prompt the model, and a link to the product with a short description. The practice app, used by students, belongs in those answers.